When Claude Sonnet 5 answers directly in cases where a tool call or a search was expected, check whether the request switches thinking off. With thinking disabled, this model is less inclined to reach for tools or think of searching. Developers who keep thinking off and still need the calls should state that expectation outright in the system prompt. The Claude API request field that puts Claude Sonnet 5 in this state is the following:

```text
thinking: {type: "disabled"}
```